Three teams at a language-school platform, working in C#, Go and Java, each wrote a big switch statement that matches the function name Claude asks for to the code that should run. Whenever someone adds a function and forgets the matching case, a request goes unanswered.

The beta tool runner in Anthropic's SDKs removes that switch. The runner is a helper that executes tools when Claude calls them and manages the request/response cycle, and every tool it receives carries its definition and its implementation together:

- **C#:** a `BetaRunnableTool` holds a `Definition` and a `Run` delegate.
- **Go:** a handler function is handed to `toolrunner.NewBetaToolFromJSONSchema` along with the tool's name and description.
- **Java:** a `BetaRunnableTool` joins an input class to a lambda.

If a lesson booking must wait for a person's approval, or needs custom logging or conditional execution, that flow belongs in a manual loop instead.